**Every morning I sit with my bank statement and tick off which Horoshop orders got paid. It's slow going. Can the MakeBox plugin help with that?**

It has a skill for that job. In Store Manager for Horoshop by MakeBox, `check-payments` compares a bank statement, or a list of payments that you as the seller provide, with your unpaid Horoshop (Хорошоп) orders. The orders confirmed by that comparison are marked as paid after approval, so the status change waits for your agreement. The plugin's Claude marketplace listing gives trigger phrases, meaning requests the skill is meant to be used for, and they include "check payments" in English and "звір оплати" in Ukrainian.